**Works in a fresh chat, fails in a long one**

A sailor planning a coastal trip shares a dozen chart screenshots and two harbor-guide PDFs with a passage-planning assistant, then links to a tide almanac PDF. The fetch fails with `content_too_large`. When the developer tries the same link in an empty conversation, it loads.

The difference is what the conversation already holds. A PDF retrieved by Claude's web fetch tool must fit within the request's PDF page and size limits, and PDFs and images already present count toward those limits. If the new file would exceed them, the `web_fetch_tool_result` block carries that error code.

The app can drop screenshots and guides that are no longer needed from the messages it sends to the Messages API, then ask again. Removal can let the fetch succeed. Lowering `max_content_tokens` will not help, because it limits only text content.